Fallback credit has no listing in Anthropic's docs for Claude Fable 5.2 on Amazon Bedrock, and none for Claude Mythos 5.2 on Bedrock either. Both models run there only on the `bedrock-runtime` endpoint. A developer planning a Bedrock deployment of either one should treat fallback credit as something that cannot be assumed.